Suppose an authorized lead of a Model Context Protocol (MCP) working group wants to invite a contributor to the organization and manage that person's access for the lead's own group, even though the contributor cannot yet open pull requests. Making this possible belongs to an area called access and accounts, which also takes in organization invitations, team membership, permissions and account provisioning. The group with that area in its scope is the MCP Infrastructure Working Group.